**How do I write the image reference for a container in my MCP Registry listing? And can I use a digest instead of a tag?**

In `server.json`, a Docker/OCI package (`"registryType": "oci"`) has an `identifier` field with the format `registry/namespace/repository:tag`. Valid examples include:

- `docker.io/user/app:1.0.0`
- `ghcr.io/user/app:1.0.0`
- `quay.io/myorg/my-mcp-server:1.0.0`

The registry host comes first, followed by the namespace, the repository name and the tag. As for your second question, yes: the tag can also be specified as a digest. The host needs to be one the MCP Registry supports, such as Docker Hub, GitHub Container Registry or Quay.io. The MCP Registry is currently in preview.